Which organization settings should an agency check before promising a client that newcomers can register from inside Claude? A developer building a connector for a comic-book collection tracker asks this about the client's Claude Console organization.

The goal calls for sign-up from your connector, in which a dialog box in Claude offers **Continue with Claude** to people adding the connector, after Anthropic turns it on. Certain data settings stop a Console organization from submitting connectors in the Console. They include:

* zero data retention
* HIPAA readiness
* a customer-managed encryption key

These three are examples, so the developer shouldn't treat the list as exhaustive. If the client's organization is affected, it contacts Anthropic support in place of submitting through the Console. The client should also hear that Signing in with Claude is a prerelease Beta Service that can change and might not be suitable for production use.